**Handover note: the service you are inheriting runs on Claude Opus 4.6**

You now own a summarization service that calls Claude Opus 4.6. These are the model details to know in your first week.

*Where the model stands.* Anthropic released Claude Opus 4.6 on February 5, 2026, and its status today is Active (legacy). It is still available, but it is no longer the current Opus model. That place belongs to Claude Opus 5.6, and Anthropic recommends considering a migration to it.

*How much time there is.* Retirement will come no sooner than February 5, 2027. Read that date as the earliest possible one. It does not announce a shutdown on that day, and it does not promise availability afterward.

*Why the repository holds two model strings.* The Claude API deployment sends `claude-opus-4-6`. That string would also be correct on Microsoft Foundry, on Claude Platform on AWS, and on Claude Models on Google Cloud in both its Google managed and Anthropic managed forms. Our second deployment goes through Amazon Bedrock, which serves this model on the `bedrock-runtime` endpoint (the InvokeModel and Converse APIs) under the Bedrock-style ID `global.anthropic.claude-opus-4-6-v1`. Do not merge the two values during cleanup.

*What the model knows.* Two dates describe this. The reliable knowledge cutoff, meaning the date through which a model's knowledge is most extensive and reliable, is May 2025 for Claude Opus 4.6. Its training data cutoff is later, August 2025. When a user asks whether the service can be trusted on a recent topic without supplied material, May 2025 is the date to compare against.